A sample delegation prompt for Claude Opus 5 restricts when the model may pass work to subagents, the helper agents a harness can launch. It is useful because Claude Opus 5 delegates more readily than prior models.

```text
Delegate to a subagent only for large tasks that are genuinely independent and parallelizable, such as a wide multi-file investigation. Do not delegate work you can finish yourself in a handful of tool calls, and do not use subagents to verify or double-check your own work. If one subagent can complete the task, use one rather than several, and keep spawn counts low.
```